**My plan was for my Skill's script to install a library when it starts and then fetch data from a web service. Will that work through the Claude API?**

Neither step will work there. Agent Skills used through the Claude API run in a sandboxed container, the one belonging to the code execution tool, and that container has two restrictions: there is no network access, and packages cannot be installed at runtime.

A script bundled in your Skill therefore can't call the web service, and it can't add the library when it starts. Design the Skill so that it depends on neither. Skills can bundle resources such as datasets, database schemas, templates and reference files, which Claude reads from the filesystem as needed, so fixed data can travel inside the Skill directory.